**`permissions.defaultMode` in Claude Code**

`permissions.defaultMode` is the Claude Code settings key that sets the default permission mode for new sessions. A permission mode determines which actions Claude Code runs without asking you. The key takes a string: `"default"`, `"acceptEdits"`, `"plan"`, `"auto"`, `"dontAsk"`, `"bypassPermissions"`, or `"manual"`. It is unset by default, and in that case the built-in default for your surface applies. This `settings.json` selects `acceptEdits`:

```json
{
  "permissions": {
    "defaultMode": "acceptEdits"
  }
}
```